Twelve clients, one ticket: a project manager at a restaurant-inventory assistant estimates that controlling where retained conversations live is a single setup task. The product serves Claude to restaurant groups through Amazon Bedrock.

Enterprise Frontier Safeguards (EFS) needs twelve rounds if all twelve use it. A platform repeats onboarding for every such end customer, once that customer's S3 bucket and KMS key have been chosen or set up. Each round begins with four steps:

1. Check that the customer is eligible.
2. Create a user profile, which identifies the customer to Anthropic, and attest to eligibility.
3. Create a Bedrock project for that customer.
4. Link the project to the profile.

Saving the bucket and key on the project and turning on EFS for it come afterward. Separate guidance should be read first for customers who already have a user profile, buy API access from the platform, or serve Claude to their own customers.